An engineering lead stopped sharing a build helper with a colleague who moved to another project. Five minutes later, the colleague mentions that a program the helper launched is still running on his laptop.

The helper is an artifact installed as an app through Claude Desktop, a beta feature, and the delay is normal. When a user loses access to an installed app, for example because its owner stops sharing it, the programs the app started stop too. That can take up to about 20 minutes.

It can take longer while Claude can't check, such as when it is offline, signed out, or using another organization. If the colleague opens the app after sharing has ended, Claude usually offers to uninstall it.